The sign-in troubleshooting entries for MCP tunnels in Claude Enterprise are where you look up a failed OAuth check by its symptom. They apply when you have connected an MCP server's connector (its entry in claude.ai), signed in with the authorization server and approved access, and the connector still doesn't show as connected. Find the entry that describes the symptom you observed and diagnose the problem from there.